How does a program get an invitation email to someone who should join a Claude Enterprise organization? First confirm that the organization's identity provider is not provisioning users automatically with JIT or SCIM, because API invites are unavailable in that setup. Then pick the role, either `user` or `managed`, and have the address ready as `email`. The expiry is not something to compute, since the server fills in `expires_at`. The Admin API endpoint that takes these values and sends the message is `POST /v1/organizations/invites`.